Box fans were sold out at Adaeze's appliance shop for much of last June. Her records show modest fan sales that month, only because she had nothing to sell. She worries that planning from those records will leave her short again.

Anthropic's Small Business plugin covers this case in its inventory-planner skill. The skill's seasonality reference builds a seasonal factor by comparing the upcoming window with the same calendar window last year, and it tells Claude to check that comparison window for a stockout, a period when the item was out of stock.

The reasoning is direct. If the item was out of stock last June, last June's units understate demand, and a factor built from them will under-order this June. The instruction for that case is "Say so instead of applying it." Claude is to tell Adaeze about the problem rather than size her fan order on that factor.